Anthropic's tax-season-organizer skill, part of the Small Business plugin, works in two modes. The first calculates quarterly estimated tax from the year-to-date net income recorded in the business's ledger. The second is year-end 1099 prep: it scans the ledger, PayPal and Stripe for contractors paid USD 600 or more, then delivers a 1099-NEC candidate list along with an action list of records that lack a W-9 or an EIN.